Halfway through receiving a reply, a podcast-transcription service's connection drops. The request was renewing one studio's Claude credentials, and the new ones never arrived. The developer assumes that the studio has to reconnect by hand.

Often it doesn't. In Linked billing, part of the Claude Platform OAuth beta, each customer has an access token that bills only them and a refresh token that renews it. A refresh at `auth.claude.com` replaces the refresh token that was sent. If that replaced token arrives again within 30 seconds, for the first time, the server returns a new pair and revokes the pair that the service never received. The service resends once, right away, and keeps only the new pair.

Two limits apply. A token that was under 30 seconds old when it was replaced gets `invalid_grant` instead, and a read timeout must not be followed by a resend.